Before the reviewing agent wraps up a pull request review, it is told to return to that review and go through it one more time. This second look is requested inside the pull request review crew, a project in anthropics/claude-quickstarts on GitHub in which Claude agents review pull requests and a person decides what merges. The instruction lives in the file `pr-review-crew/prompts/again.md`.